**Working on the files on your own computer**

When a project sits on the computer in front of you and Claude should reach those files directly, the session needs to execute on that computer. In Claude Desktop's Code tab, the Claude Code interface inside the desktop app, the environment that does this is called Local. Pick it in the environment selector before you send the first message of the session.